**Q: If I set `COMPOSE_FILE` for a self-hosted Claude Managed Agents restore, do I list only my extra files? I figured the base file was implied.**

A: List every file. When your stack uses extra Compose files, `COMPOSE_FILE` must name all of them, including `docker-compose.yml` and any `docker-compose.override.yml`. For a stack with an egress file, that looks like this:

```bash
export COMPOSE_FILE=docker-compose.yml:docker-compose.egress.yml
```

If the stack has a custom project name, export that as `COMPOSE_PROJECT_NAME` too. Set both in the terminal where you run Compose commands, and use that terminal for every `docker compose` command during the backup restore.